A SaaS agreement review in Anthropic's commercial-legal plugin depends on a configured playbook for the side the company is on, either sales or purchasing. If that side reads `[Not configured]`, Claude is instructed to halt and tell the user to run `/commercial-legal:cold-start-interview --side <side>` first. The review can go ahead only after that, according to the saas-msa-review skill in the claude-for-legal repository.